An esports coach wants a one-click digest of the analyst's season review, which the team's TypeScript tool has already stored through Claude Platform's Files API. What remains is asking the question and printing the answer.

One Messages API call does it, with no beta header. The user message holds a text block with the question and a `document` block naming the file by `file_id`:

```typescript
const response = await client.messages.create({
  model: "claude-opus-5-6",
  max_tokens: 16000,
  messages: [
    {
      role: "user",
      content: [
        { type: "text", text: "Summarize the key findings in this report." },
        { type: "document", source: { type: "file", file_id: uploaded.id } },
      ],
    },
  ],
});

for (const block of response.content) {
  if (block.type === "text") console.log(block.text);
}
```

The loop prints only the text blocks of the reply. File content used this way is billed as input tokens. The Files API needs SDK 0.119.0 or later and is unavailable on Amazon Bedrock and Google Vertex AI.